The create and review step of the Agent Skills lifecycle sets the conditions for approving a Skill for Claude in an enterprise. It requires a security review that follows the review checklist, a list of vetting steps such as reading all directory content and checking for hardcoded credentials. It also requires an evaluation suite of representative test queries before approval. Separation of duties applies, so a Skill's author should not act as its reviewer.